**I only have a couple of minutes. Is it true I can get litigation-legal working in about that time?**

Yes. The plugin's `/cold-start-interview` skill opens with what it calls a fork-first preamble, kept to 3-4 short lines, which asks you to pick quick or full setup before the interview begins. The quick option takes about 2 minutes. It captures your role (in-house, firm associate or solo), your practice setting, your side default (plaintiff or defense) and your active matter count. For risk calibration, house brief style and privilege conventions it supplies working defaults instead of your own settings. The full option is quoted at 15 minutes.